Every morning at five, a scheduled Go job at a vineyard asks Claude whether conditions suit harvesting and emails the reply to the crew. Claude may call a weather tool along the way, but the job cares only about the finished answer.

The Anthropic Go SDK's tool runner, which is in beta, has a method for this one-shot use. Given a `runner` created with `client.Beta.Messages.NewToolRunner`, `RunToCompletion` runs the conversation loop until Claude produces a final response:

```go
message, err := runner.RunToCompletion(context.Background())
if err != nil {
    log.Fatal(err)
}
```

The method takes a context and returns a message and an error. The message is a `*BetaMessage`, not a string, and its `Content` is a `[]BetaContentBlockUnion`. To fill the email body, the job loops over `message.Content`, narrows each block with `AsAny()`, and reads `Text` from each `anthropic.BetaTextBlock`.